**Our deploy script pushes custom Skills through the Skills API. A colleague says Anthropic's Skill content scanning will vet them on the way in. True?**

Your colleague is mistaken about that route. Skill content scanning is an option that Claude Enterprise organizations can turn on, and it applies to custom Skills uploaded in two places: claude.ai and Claude Cowork. Uploads made through the Skills API (the `/v1/skills` endpoints) aren't covered, and neither are uploads made through the Claude Console.

Anything your script deploys therefore goes unscanned even if your organization has the feature enabled. For those Agent Skills, stick to ones you wrote or got from Anthropic, and thoroughly audit all bundled files of any Skill whose origin you don't trust.